**One of my three pending lookups is slow. May I return the two fast results now and send the third in a later request?**

No. When a programmatic tool calling response on the Claude API pauses, you return a `tool_result` for every pending programmatic call in a single user message. Programmatic calls are the ones Claude's script makes from the code execution container (`code_execution_20260120` or later), so wait for all three and send them together:

```json
{
  "role": "user",
  "content": [
    { "type": "tool_result", "tool_use_id": "toolu_a1", "content": "..." },
    { "type": "tool_result", "tool_use_id": "toolu_b2", "content": "..." },
    { "type": "tool_result", "tool_use_id": "toolu_c3", "content": "..." }
  ]
}
```

Repeat this step, with the full history, `container` ID and `tools`, each time the response pauses again. Watch the slow lookup: a pending call times out about 4 minutes after the code makes it.